**I manage a research team, so I'm curious. With Claude in the loop, do Pacific Community Ventures' data scientists still check every survey response by hand?**

They no longer do. According to the Claude case study, Pacific Community Ventures (PCV), a community lender, moved its data scientists from coding every response, meaning categorizing each one, to running spot checks. In the early days of AIKKA, PCV's voice survey tool, nearly everything was still reviewed by hand. Over the year before the case study, confidence in Claude's tagging grew enough to make the switch, which freed time for deeper analysis. The case study puts the team's qualitative research at 10x or more of what the same small team could manage before. CEO Bulbul Gupta noted that monitoring, evaluating and assessing the insights remains the team's job.